**Q: In Claude Code's auto mode, `Remove-Item $dir/*` got blocked. Shouldn't the classifier have judged it safe?**

The classifier, the model that reviews actions on your behalf in auto mode, never saw that command. When the PowerShell tool is enabled, Claude Code rejects `Remove-Item` with a wildcard target before classifier review, without prompting you, and it does so in every permission mode. A target counts as a wildcard if it's a bare `*` or if it ends in `/*` or `\*`. Putting the folder in a shell variable makes no difference, because a glob under a variable is covered too. All of these are denied:

```powershell
Remove-Item *
Remove-Item dist\*
Remove-Item $dir/*
```